**Is my simple Python stream loop for Managed Agents custom tools ready to ship?**

*It answers calls on `agent.custom_tool_use` and breaks on any idle event.*

First, guard the exit so the loop keeps listening while calls are pending in Claude Managed Agents (beta). Here `answer_call` is your own function:

```python
with client.beta.sessions.events.stream(session.id) as stream:
    for event in stream:
        match event.type:
            case "agent.custom_tool_use":
                answer_call(event)
            case "session.status_idle" if event.stop_reason.type != "requires_action":
                break
```

Gaps remain. A loop like this doesn't handle dropped streams or restarts, and it doesn't answer confirmations for built-in or MCP tools. If a call closes while someone is approving it, such as after an interrupt or another client's denial, a handler that simply acts on the approval still runs the tool. For production in Python, TypeScript, or Go, consider the SDK's tool runners, which reconnect for you.